**I've split my documents into chunks for a RAG app built on the Claude API. What am I supposed to do with them next?**

Your next job is working out which of those chunks are most relevant to the question a user asks. In a RAG (retrieval-augmented generation) pipeline, chunking means breaking a document into smaller pieces of text, and the step that follows is essentially a search problem. You look through all of your text chunks and identify the ones that relate to what the user is asking about.

Suppose someone asks, "How many bugs did engineers fix this year?" The pipeline has to go across every chunk and pick out the ones that bear on that question. The most common approach to this search is semantic search with text embeddings.